Rillet, the agentic ERP powered by Claude, is available through Claude Marketplace. Customers who are eligible can put a portion of their Anthropic commitment toward the purchase. The listing's section on how to buy Rillet invites organizations to contact the team to find the right path for them.